Who runs the service, and who sends the bill, when an application signs its agent requests with AWS credentials and directs them to Amazon Bedrock? AWS does both. This arrangement is Claude Managed Agents on Amazon Bedrock, and it is a beta. Operation and billing sit with AWS, the destination of the requests is Amazon Bedrock, and the signing credentials are the developer's own AWS credentials.